The access token exported to `ANTHROPIC_AUTH_TOKEN` after an interactive `ant` CLI admin sign-in is short-lived, and nothing renews it in that variable. When Claude Platform Admin API requests start to return 401, rerun the export, which gets a new token if the old one has expired:

```bash
export ANTHROPIC_AUTH_TOKEN=$(ant auth print-credentials \
  --profile admin --access-token)
```

If 401 responses continue, sign in again with the same `ant auth login` command that you used before, whether it had `--admin` or `--scope "org:admin"`, and then run the export once more.